A generated standup update can be formatted for Slack, for email or for whatever standup tool the team uses; the user only has to ask. It also helps to follow up the draft with nuance about priorities or blockers, and to make the command a morning habit so that notes are never put together in a scramble. These three pieces of advice are the tips given in `/standup`, a skill in the Engineering plugin of Anthropic's `anthropics/knowledge-work-plugins` repository.